**Where should I register an app that lets people sign in with Claude?**

*I'm new to this. All our Claude usage goes through Google Cloud, on the Anthropic managed offering, so I figured I'd create the app in that organization.*

That organization is the wrong place for it. Signing in with Claude (beta) isn't supported on Claude Models on Google Cloud (Anthropic managed), so the Anthropic organization that setup created for your Google Cloud project can't provide the feature.

Create the app in an organization on the first-party Claude API instead. The organization tied to your Google Cloud project is separate from any Anthropic organization your company already has.